Scholar Gateway, Wiley's Beta connector for scientific literature, can be used in Claude Code once it has been connected in Claude. The order is as follows. First, connect Scholar Gateway in Claude, which an individual does under Settings > Connectors by authenticating with a Wiley account. Next, sign in to Claude Code with the same Claude account. To switch accounts, run:

```
/login
```

Finally, restart Claude Code.